An RBAC (role-based access control) Group that already exists in an Anthropic organization can be brought under Terraform management using its ID. With the Anthropic Terraform provider, the ID replaces the placeholder in a command such as this one:

```shell
terraform import anthropic_rbac_group.example_rbac_group '<rbac_group_id>'
```

The group is then imported into the resource labelled `example_rbac_group`, whose type is `anthropic_rbac_group`.